**I'm the estimator, and honestly I'm nervous about typing our labor and burden rates into a chat. Where do they end up with Claude for Manufacturing, and who sees them?**

The plugin's `onboarding` skill has Claude tell you this at the moment it asks. The rates are saved in the plant profile, so quotes and the morning report can use them without asking again. Anyone at the plant who can see the plugin's memory can read that profile. The numbers never go on a customer quote. You are also offered an alternative in the same breath: if you would rather keep the rates out of the profile entirely, your IT team can set them as environment variables instead.